The `triage-nda` skill, in the Legal plugin of Anthropic's knowledge-work-plugins repository, includes a rule for documents that are not actually non-disclosure agreements. Its example is a document labeled as an NDA that contains substantive commercial terms. In that case the skill tells Claude to flag the document immediately as RED, the classification for significant issues that require full legal review, and to recommend full contract review instead.